Until a user asks for something that fits a Skill's description, the how-to material of that Skill stays out of Claude's context window. A matching request changes this: Claude issues a bash command to read a file from the filesystem, and the workflows, best practices and guidance in it become available. That file is `SKILL.md`, and its main body is what Agent Skills on Claude Platform call Level 2, or Instructions. Agent Skills are directories of instructions, metadata and optional resources that Claude uses when they are relevant.